Requests for an MCP tunnel made by the Anthropic Terraform provider always carry `mcp-tunnels-2026-06-22` in the `anthropic-beta` header, along with the provider-level `betas`. To send further values for one tunnel, list them as strings on that tunnel's resource. If this list is the only thing edited, Terraform performs an in-place update. The setting is the optional `betas` argument of `anthropic_beta_tunnel`.